**Q: I figured Apple's `.deep` reasoning level would give me Claude's maximum effort. Is that how it translates?**

No, `.deep` maps to `high`, not `max`. The beta Swift package `ClaudeForFoundationModels` converts the Foundation Models framework's reasoning levels to Claude effort on each request:

- `.light` becomes `low`.
- `.moderate` becomes `medium`.
- `.deep` becomes `high`.
- `.custom` accepts a Claude effort name directly, such as `"xhigh"` or `"max"`.

A reasoning level is a hint, not a contract, so a level that the model doesn't accept is dropped. If you set `fixedEffort:` on `ClaudeLanguageModel`, that pinned level takes precedence over these per-request hints.